The input column of an eval often does not hold complete prompts. In the design described by the Claude Cookbook recipe "Building evals" (March 3, 2024), it commonly contains a set of variable inputs, and these are fed into a prompt template at test time to form the prompt sent to Claude. In the recipe's leg-counting eval, for instance, a value such as "The animal is a human." is the variable, and the instructions around it belong to the template.